**`|` and `,` in a Claude Code hook `matcher`**

The `|` separator lets one `matcher` string in a Claude Code hook cover several tool names. The `,` separator is equivalent, so these two values match the same tools:

```json
"matcher": "Edit|Write"
```

```json
"matcher": "Edit,Write"
```

The comma form depends on the version. Before v2.1.191, a comma fell through to regex evaluation and the matcher never matched, so anyone on an earlier version should write `|`.